**The model list is empty after a provider change**

Sofia administers Claude Desktop on 3P for an engineering consultancy. In the Enterprise Admin Console she switches **Inference provider** to **Claude Platform on AWS**, and the model settings that she had entered earlier are gone.

This is expected: changing the provider clears the **Models** settings. Whatever authentication method she uses, Sofia enters the settings that she still wants and updates any permission policy that selects models.

Whether she must add a model depends on **Credential kind**. With **Interactive sign-in** (AWS sign-in) or **Cloud vendor profile** (an AWS profile), the connection needs at least one full model ID under **Models**, such as `claude-sonnet-5-5`. Model IDs are the same as on the Claude API. A connection that uses **Helper script** is the exception, because Claude Desktop then finds the models that the workspace offers. She clicks **Save changes** when the settings are complete.